The desktop client app is the public client that Claude Desktop on 3P signs in as when it uses the remote Microsoft 365 connector. It uses PKCE and needs no secret. The organization creates it in **Entra admin center → App registrations → New registration**, with the name `Claude Desktop` or another preferred name. **Supported account types** is set to *Accounts in this organizational directory only*, and the **Redirect URI** uses the platform *Mobile and desktop applications* with this value:

```text
http://127.0.0.1/callback
```